Only two values need editing before you test a self-hosted Claude Managed Agents backup on Docker Compose: the path of the backup and the path of its backup key. Leave `$POSTGRES_USER` and `$POSTGRES_DB` as written, because their values come from the container. With the stack still up, go to its Compose directory and run this chain, which recreates the `_restored` test database and loads it:

```bash
docker compose exec -T postgres sh -c 'psql -U "$POSTGRES_USER" -d postgres \
    -c "DROP DATABASE IF EXISTS ${POSTGRES_DB}_restored" -c "CREATE DATABASE ${POSTGRES_DB}_restored"' \
  && age -d -i cma-backup.agekey cma_server-<old-version>.dump.age \
 | docker compose exec -T postgres sh -c 'pg_restore -U "$POSTGRES_USER" -d "${POSTGRES_DB}_restored" --no-owner --exit-on-error'
```